The Docker Compose fingerprint command for a Claude Enterprise MCP tunnel reads the certificate authority (CA) certificate from `data/ca.crt` and prints its SHA-256 fingerprint. It applies on release 3.0.0 or later, to installs that don't use your own server certificate. Because the path is relative, run it from the deployment directory, and use the first host if you added hosts.

```bash
sudo cat data/ca.crt | openssl x509 -noout -fingerprint -sha256 | cut -d= -f2 | tr -d : | tr A-F a-f
```